Financial analysis is among the use cases that Anthropic lists on its Claude in Microsoft Foundry page. Anthropic says Claude can handle "everything from entry-level financial analysis to advanced predictive modeling." In doing so, according to the page, Claude connects insights across three kinds of material: regulatory filings, market reports and internal data. The statement is about Claude generally and mentions no model version.